**Comparison: `ProspectorCompany` and `Organization` queries in the Common Room prospect skill**

The prospect skill in the partner-built Common Room plugin gives Claude different instructions for the two company object types. The tool `commonroom_get_catalog` is where Claude is told to check which filters each type has.

| | `ProspectorCompany` | `Organization` |
|---|---|---|
| Which companies | Not yet in Common Room | Already in the workspace |
| Filters | Firmographic and technographic only: industry, size, geography, funding, revenue, tech stack | Adds signal, score, segment, CRM and custom-field filters |
| Signals, scores, activity | None | Signal and score filters available |
| Intended use | Net-new lists, territory planning, top-of-funnel expansion | Prioritizing warm accounts, expansion candidates, intent within existing pipeline |

**Scope.** At the start, the skill has Claude fetch the `Me` object, which supplies the user's segments. That matters for `Organization` prospecting, where the default is to filter within "My Segments". The default holds unless the user asks for a broader search.

**Fields returned.** A `ProspectorCompany` query gives back only `id` and `name` by default. To avoid a second call, the skill has Claude request seven fields in the query itself: `primaryWebsite`, `employees`, `revenueRange`, `subIndustry`, `technologies`, `raised` and `location`.

**Recent news.** Prospector doesn't cover recent news such as funding, product launches and leadership changes. For net-new results, Claude is therefore told to run a quick web search on the top 3–5 companies and to add the findings as brief annotations next to each company.

**Result columns.** Net-new results are shown under Company, Domain, Industry, Size, Capital Raised, Revenue and Location. Results already in Common Room use Company, Industry, Size, Top Signal, Signal Date, Score and CRM Stage.